An MCP server that wants an email address, URI, date or timestamp from a user can set `format` to `email`, `uri`, `date` or `date-time` on a string, and bound its length with `minLength` and `maxLength`. A value within a range calls for `minimum` and `maximum` on a `number` or `integer`, while a yes-or-no answer calls for `boolean`. All three accept `title`, `description` and `default`. These are the string, number and boolean schemas of form mode elicitation in the 2026-07-28 Model Context Protocol specification.

```json
{ "type": "number", "minimum": 0, "maximum": 100, "default": 50 }
```

```json
{ "type": "boolean", "title": "Display Name", "default": false }
```